Delete Bundle Domain, the beta Claude API method for deleting a Claude Tag Bundle Domain, lists three error codes that come with HTTP status 400: `bundle_attachment_not_supported`, `bundle_on_call` and `domain_read_only`. The last one signals that the Bundle Domain is read-only. Each code is delivered as the value of `error.details.error_code` in the response body.